**Q: When I look up an agent that doesn't exist, the `ant` CLI shows the full error response. Could you show me how to get the readable message instead, and what the output looks like?**

Combine `--transform-error` with `--raw-output`. The first flag, set to `error.message`, reduces the error response to that one field, and the second prints the field without quotes:

```bash
# No agent has this ID, so the API returns an error
ant beta:agents retrieve --agent-id agent_011CZZVDfwpymJkThABEftc3 \
  --transform-error error.message --raw-output
```

```text
GET "https://api.anthropic.com/v1/agents/agent_011CZZVDfwpymJkThABEftc3": 404 Not Found
Agent not found.
```

Two lines appear: the method, URL and status come first, and the trimmed message follows. Both go to stderr, and the exit code is 1. Should the transform match nothing, the CLI falls back to printing the entire response body.